**Members say Cowork now asks for approval every time a connector tool changes something. Which event would confirm that an org setting was flipped, and are lookups affected too?**

Search the Claude Compliance API activity feed (`GET /v1/compliance/activities`) for `org_cowork_mcp_always_allow_disabled`. The feed records it when the "Always allow" option for connector tools in Cowork is disabled for the organization. From then on, every use of a connector tool that can make changes requires approval, which matches what your members describe.

Read-only connector tools sit outside this setting, so turning "Always allow" off does nothing to them. To fetch only these records:

```
GET /v1/compliance/activities?activity_types[]=org_cowork_mcp_always_allow_disabled
```

The response object is named `OrgCoworkMcpAlwaysAllowDisabled`.